A spreadsheet or report that must match how a team already works calls for two items in one prompt to Claude: the skill to use and the format the result needs. For a discounted cash flow (DCF) model, the user describes the expected layout and appends "please use DCF skill" to that same message. This habit applies to any Claude deliverable that has to slot into an established workflow, and not only to the six Claude for Financial Services Skills. Those six are a waitlist-only research preview for Claude for Financial Services users.